A maintainer of Anthropic's `ant` command-line tool keeps seeing the same mistake in hand-written Go code and wants reviewers to catch it from now on. She opens `REVIEW.md` in the anthropics/anthropic-cli repository to add a rule and has to decide where it goes.

The file gives reviewers two kinds of lists. One names issues to report as Important, alongside functional bugs. The other names issues not to report. A generator writes most of the file. Rules for reviewing the repository's hand-written code go under the heading "This repository's own rules", which has its own two lists, one to report and one to leave alone.

Her new rule therefore goes under that heading. If she wanted to change a line anywhere else in `REVIEW.md`, the file says that the change belongs in the generator.